`b.type == "text"` is the test that picks the assistant's words out of `response.content` in the Anthropic Python SDK. That attribute is a collection of typed blocks, not a string, and a Claude reply can include other types such as `thinking`. Combined with `next`, the filter yields the text of the first text block, and the second argument supplies `""` when no text block exists.

```python
response = client.messages.create(
    model="claude-opus-5-6",
    max_tokens=1024,
    messages=[{"role": "user", "content": "Hello"}],
)
text = next((b.text for b in response.content if b.type == "text"), "")
```